**The problem Agent Skills address**

Agent Skills, an open format for extending AI agents, exist because increasingly capable agents often lack the context they need to do real work reliably. A skill packages procedural knowledge together with context specific to a company, a team or a user. The package is a portable, version-controlled folder, and an agent loads it on demand.